A cybersecurity training vendor is closing the account of a customer that used Enterprise Frontier Safeguards (EFS) on Claude Platform. One Safety Case is still open, and the engineer suggests archiving the linked workspace now and letting the customer reply whenever convenient.

The first step in deleting a user profile that has a linked workspace covers this situation. The platform stops every request that carries the user profile ID. It then has the customer respond to open Safety Cases and waits until they close.

A late reply risks going unread. Archiving a linked workspace detaches its bucket, and after the bucket is detached, Anthropic might not read a response. The engineer should halt the customer's traffic, get the response submitted, see the case close, and only then continue to saving files and archiving.